**What tier do inline `plugins` mods get in Claude Code tests? Can I change it?**

An inline mod in the `plugins` array of a `claude-code/testing` test loads as `user`. A tier is a mod's place in the order mods run in. To put an inline mod somewhere else, add a `tier` field to that mod's object, next to `name` and `register`:

```typescript
const reader = {
  name: 'reader',
  tier: 'append',
  register(on) {
    on('tool.call', async ($, e, next) => {
      return { result: 'reader answered' }
    })
  },
}
```

Keep this field separate from the `tier()` function in your mind. A call such as `tier('prepend')` at the top of the file positions the mod under test, while the `tier` field positions only the inline mod that carries it.